**Q: While configuring workload authorization grants I noticed `agent_identity.direct.audiences`. Should the authorization server's token endpoint go in there too, for completeness?**

Leave it out. In self-hosted Claude Managed Agents settings, every token endpoint has to stay out of `agent_identity.direct.audiences`. If one were listed, an MCP server could offer an agent token at that endpoint as though it were a grant, the short-lived JWT your server signs and trades for an OAuth access token. For this beta feature, the token endpoint's host and port belong in `mcp.allowed_hostnames`, and the authorization server itself is listed under `agent_identity.wag.authorization_servers`.